**What a null `path` means in memory history**

A memory version whose `path` is `null` has been redacted, and no other condition empties that field, which otherwise shows where the memory lived when the write happened. Such a version also has `null` for `content`, `content_sha256` and `content_size_bytes`. Its author survives, because redaction leaves `created_by` untouched. In responses from List Memory Versions, a beta Claude API endpoint, the time of the redaction appears in RFC 3339 format in the field `redacted_at`.